Working on a helper for the Anthropic SDK for Java, a contractor named Luis types out by hand the names of every variant his code must handle. The same names already appear in the SDK's generated code. If one were ever left off his list, the helper would misbehave, and he wants to know whether a reviewer will object.

A reviewer will, unless a test guards the list. REVIEW.md in anthropics/anthropic-sdk-java reports as Important "A hand-written list of fields, variants or names that generated code also carries, where a missed member would cause a bug, with no tripwire test". All three conditions matter: the list duplicates something generated code carries, a missed member would cause a bug, and no tripwire test (one that catches a missed member) exists. Luis's list meets the first two, so he adds the test.